**Claude gives me a tool name and some input. What's a simple way to send that to the right Python function, and what happens if the name doesn't match anything?**

Use a routing function. Claude Academy's "Claude with Amazon Bedrock" course compares the name in `if`/`elif` branches and unpacks the input as keyword arguments with `**`:

```python
def run_tool(tool_name, tool_input):
    if tool_name == "get_current_datetime":
        return get_current_datetime(**tool_input)
    elif tool_name == "set_reminder":
        return set_reminder(**tool_input)
    elif tool_name == "add_duration_to_datetime":
        return add_duration_to_datetime(**tool_input)
    else:
        raise Exception(f"Unknown tool name: {tool_name}")
```

A name without a branch falls through to the `else`, which raises an exception that includes the offending name. Each new tool you offer to Claude therefore needs its own `elif` line here, in addition to its JSON schema in the `tools` array.